**Before the thermostat acts on a tool call**

A smart-home hub lets Claude adjust heating through strict tool use, in which tool calls are meant to match a schema. The handler runs each call as soon as it arrives, assuming that the arguments always fit. The team is moving from Claude Sonnet 5.5 to Claude Sonnet 5.6.

That assumption needs a guard. On Claude Sonnet 5.6, a response that doesn't match the schema, which is rare, can have this stop reason:

```text
schema_enforcement_failed
```

Claude Sonnet 5.5 doesn't return it, so older handlers may not look for it. It applies to both structured outputs and strict tool use. On Amazon Bedrock, the mismatch produces an error instead.

The hub should check the stop reason first and handle the failure before running a strict tool call. Code that parses JSON from structured outputs needs the same check ahead of the parser.